**"Bedrock is Bedrock", right?**

*A teammate says the two Amazon Bedrock options support the same Claude models for thinking budgets, so it doesn't matter which we pick. I'm not sure.*

Your doubt is justified. For extended thinking, the legacy setting that pairs `thinking.type: "enabled"` with `budget_tokens` on the Messages API, the two variants have different lists. Amazon Bedrock lists a single model, Claude Haiku 4.5, as available. Amazon Bedrock (bedrock-runtime) lists four: Claude Opus 4.5 and Claude Haiku 4.5 as available, and Claude Opus 4.6 and Claude Sonnet 4.6 as deprecated. If you need a budget on Claude Opus 4.5, bedrock-runtime is the Bedrock variant that lists it. Claude Haiku 4.5 is the only model both variants share.